A user who wants to uncover co-sell opportunities without leaving a Claude conversation is one audience for a plugin in the Claude marketplace. Its listing also promises real-time ecosystem context in AI responses and smarter prioritization. These claims come from Crossbeam's listing and describe the Crossbeam MCP Server.